**Does signing in through Claude apps gateway start sending Claude Code telemetry right away? And will developers notice when we enable it?**

Client telemetry through Claude apps gateway is off by default. It turns on for connected developers when you configure `telemetry.forward_to`, the gateway setting that lists the destinations for their OpenTelemetry (OTLP) traffic. Set it together with `listen.public_url`, and the gateway pushes the exporter settings to connected clients.

Developers will notice the change: each interactive Claude Code client shows a security approval dialog for the pushed settings. Each destination receives metrics only by default.